An IT developer at a publishing house is connecting the HR system to the company's Claude Enterprise (claude.ai) organization, so that new editors are invited and leavers are removed automatically. He copied a script from a friend whose company has a Claude Console organization, and it also manages workspaces and API keys.

The Admin API fits the job, with differences for Claude Enterprise. These organizations call it with an Enterprise Admin API key created in claude.ai. Among the core endpoints (members, invites, workspaces, API keys, federation resources, and organization info), only members, invites, and organization info apply to them. He keeps the member and invite automation and drops the workspace and API key steps.

For a usage and cost report, a Claude Enterprise organization can also call the Usage and Cost Analytics API. That API is in beta and takes a key with the `read:analytics` scope.